**Someone else manages DNS for an MCP hostname we use. Any harm in adding it to `mcp.private_hostnames` on our self-hosted Claude Managed Agents server?**

There is a real risk, so leave it off that list. The `mcp.private_hostnames` setting lets your server reach a Model Context Protocol (MCP) hostname at a private address. Whoever controls the name's DNS records can then point your server at other private addresses in your network. List a hostname as private only when those records are under your control.

The alternative in self-hosted Claude Managed Agents is to allow the MCP server's IP address in `mcp.allowed_hostnames` and use it in the agent's URL. That requires a certificate that includes the address, and it is appropriate only if you trust your other allowed MCP servers.